**I'm writing a wrapper around the memory store delete call. Which headers does the endpoint list, and what types are they?**

The Claude API's Delete a Memory Store endpoint (`DELETE /v1/memory_stores/{memory_store_id}`, in beta) lists three headers, and all three are marked optional:

- `anthropic-version` is a string.
- `anthropic-beta` is an array of `AnthropicBeta` values.
- `anthropic-workspace-id` is a string.

Anthropic's example requests do send two of them on every platform: `anthropic-version: 2026-10-21` and `anthropic-beta: agent-memory-2026-07-22`. The `anthropic-workspace-id` header appears in the example for Claude Platform on AWS. Keep in mind that the call your wrapper makes is permanent, since it deletes the store's memories and memory versions too.